**`sandbox.failIfUnavailable` and a sandbox that can't start**

`sandbox.failIfUnavailable` marks the exception to a reporting change in Claude Code 2.1.328 (November 19, 2026). Unless that setting is set, a sandbox that can't start was reported in a new way: Claude Code refused the next sandboxed Bash command, and the refusal said that the sandbox was off for the session.